**Is the agent's ID all I need to export from Terraform?** *My application will start Claude Managed Agents sessions, and so far my configuration outputs only the agent.*

Export a second value. A Managed Agents session needs two IDs: the agent's and the environment's. The agent is the bundle of model, system prompt and tools, and the environment is the isolated cloud container where those tools run. With the Anthropic Terraform provider (in beta), each resource has an `id` attribute that an output can expose:

```hcl
output "agent_id" {
  value = anthropic_beta_agent.assistant.id
}

output "environment_id" {
  value = anthropic_beta_environment.sandbox.id
}
```

Here `assistant` and `sandbox` are the names given to the `anthropic_beta_agent` and `anthropic_beta_environment` blocks, so substitute your own.